No SPIRE Agent on the nodes means the pods have no SPIRE Workload API from which to fetch a JWT-SVID, the signed JSON Web Token that carries a workload's SPIFFE identity. A self-managed Kubernetes cluster in that position still has a federated route to the Claude API: it authenticates with the projected service-account tokens native to the cluster, in place of JWT-SVIDs. Both routes belong to one Claude Platform feature, Workload Identity Federation (WIF), so leaving SPIRE out changes the token that is used rather than the feature.